**MCP log levels**

Log levels in the Model Context Protocol (MCP) are the eight standard syslog severity levels specified in RFC 5424. In order from least severe to most severe, they are `debug`, `info`, `notice`, `warning`, `error`, `critical`, `alert` and `emergency`. A server labels each log message that it sends to a client with one of these levels. They are part of MCP Logging, a feature deprecated as of protocol version `2026-07-28`.